**Code review: a Python `str_replace` handler for Claude's text editor tool**

A teammate submitted this function to run `str_replace`, the command with which Claude's text editor tool (`str_replace_based_edit_tool`) replaces existing text in a file:

```python
def replace(file_path, old_text, new_text):
    with open(file_path, "r", encoding="utf-8") as f:
        content = f.read()
    with open(file_path, "w", encoding="utf-8") as f:
        f.write(content.replace(old_text, new_text))
    return "Successfully replaced text"
```

**Comment 1: uniqueness is never checked.** The command requires an exact match, and the application should make sure the old text appears once and only once. This draft reports success with zero matches and rewrites every occurrence when there are several. Count first, and return an error message for either case.

**Comment 2: the write can empty the file.** An error raised during this write, caused by invalid Unicode, would leave the file with no contents. Passing `errors="replace"` to `open` writes `?` for invalid Unicode instead.

**Revised version:**

```python
def safe_replace(file_path, old_text, new_text):
    """Replace text only if there's exactly one match."""
    with open(file_path, "r", encoding="utf-8") as f:
        content = f.read()

    count = content.count(old_text)
    if count == 0:
        return "Error: No match found"
    elif count > 1:
        return f"Error: Found {count} matches"
    else:
        new_content = content.replace(old_text, new_text)
        # Write ? for invalid Unicode, since an error here would leave the file empty
        with open(file_path, "w", encoding="utf-8", errors="replace") as f:
            f.write(new_content)
        return "Successfully replaced text"
```

**Comment 3: add a check after the edit.** The string "Successfully replaced text" says only that the substitution happened. Once Claude has changed a file, the caller should verify the result by running tests or confirming that the code still works as expected.